Arnab Bose, Asana's Chief Product Officer, was asked by Asana's communications team to review a briefing document for a speaking engagement. He @-mentioned an AI agent on the task and asked it to also factor in his talk track from an earlier talk. His message was brief because he had used that agent many times and the material was already in the Work Graph, Asana's model of tasks, projects, goals, and conversations. A communications colleague could see his request and the agent's response and go back and forth with the agent at the same time.